Detecting that a whole Claude Managed Agents session was archived, or that its primary thread ended, requires a subscription to `session.status_terminated`, since no thread-level webhook covers that case. Child threads in a multiagent session are handled separately in the Managed Agents beta. When one of them runs out of retries or gets archived, the event delivered is `session.thread_terminated`.